**Our staff keep getting asked to sign back in to Claude Desktop on Claude for Government. I assumed that keeping the app open held the session. What actually ends it, and who can change that?**

An open Claude Desktop window does not keep a Claude for Government session alive by itself. A session ends after the stretch of inactivity that **Session idle timeout** controls. It also ends when it reaches **Maximum session length**, if that setting has a value, or when the user or an administrator signs it out. If the prompts come more often than you intend, ask a tenant administrator or organization owner to review **Session idle timeout** and **Maximum session length** on the Config page of the Claude for Government portal.